An onboarding checklist app at a biotech lab has a "Verify" button next to the step for turning on directory sync in Claude Enterprise. An administrator turns it on, presses the button and still sees "Off". The developer's first idea is to append `?refresh=true` to defeat a cache.

That addition would return a 400, because the Compliance API's Security posture endpoint accepts no query parameters. It is also unnecessary: every call evaluates every control at that time.

```bash
curl --fail-with-body -sS \
  "https://api.anthropic.com/v1/compliance/organizations/91012d09-e48b-438e-a489-1bebfd8fa6f9/security_posture" \
  -H "x-api-key: $ANTHROPIC_COMPLIANCE_ACCESS_KEY" \
  -H "anthropic-version: 2026-10-21"
```

A fresh evaluation can still lag, since a change from the last few minutes might not show. The button should tell the administrator that a recent change may be missing, then repeat the same request a few minutes later and read `current_value` on the `directory_sync_enabled` entry. The Compliance Access Key needs `read:compliance_org_data` or `read:org_audit`.